**Q: I just set up legal-builder-hub and honestly wouldn't know what to do next. Does the setup interview give any guidance at the end?**

It does. In the legal-builder-hub plugin from Anthropic's anthropics/claude-for-legal repository, the cold-start-interview skill tells Claude to ask "Want to see what I can help with?" after writing your practice profile. If you say yes, Claude is to show a specific list of what the plugin does, not a generic template. The skill says this one offer solves two problems: the cold-start problem, where the user doesn't know what to do first, and the value-prop problem, where the user doesn't know what the plugin can do. Claude is told to skip the offer if you already named a concrete first task during the interview.